A computer science lecturer is building a teaching assistant on Claude Managed Agents and wants it to browse GitHub repositories. He has seen several ways of giving an agent new abilities and cannot tell them apart.

Managed Agents has three extension patterns: custom tools, `resources=` mounts, and MCP toolsets. The third fits here. An MCP toolset points the agent at an external server that implements the Model Context Protocol, and GitHub has such a server. In the Python SDK, he names the server under `mcp_servers` and refers to it by that name in an `mcp_toolset` entry:

```python
from anthropic import Anthropic

client = Anthropic()
agent = client.beta.agents.create(
    name="course-assistant",
    model="claude-sonnet-5-5",
    system="You navigate GitHub repositories on behalf of the logged-in user.",
    mcp_servers=[
        {
            "type": "url",
            "name": "github",
            "url": "https://api.githubcopilot.com/mcp/",
        }
    ],
    tools=[
        {
            "type": "mcp_toolset",
            "mcp_server_name": "github",
            "default_config": {
                "enabled": True,
                "permission_policy": {"type": "always_allow"},
            },
        }
    ],
)
```

The GitHub token is supplied separately, through a vault referenced when the session is created.